Priya, a backend engineer at a logistics firm, has just deployed the Vercel self-hosted sandbox quickstart from `anthropics/claude-quickstarts` (`managed-agents/self-hosted-sandboxes/vercel`). Before registering its URL in the Console, she wants to know which requests the endpoint accepts and how much work a single call will take on.

The endpoint is the Vercel Function `api/webhook.ts`, and it exports only `POST`. It caps the request body at 1 MiB and then checks the signature on Anthropic's `session.status_run_started` webhook, which it verifies with `client.beta.webhooks.unwrap()`. After the check, it polls the self-hosted environment's work queue and acks each work item it claims, repeating until the queue is empty. The loop handles 25 items at most. The webhook is only a wake-up signal, so the function drains what is queued, and one delivery recovers deliveries that were missed.